**Claude Code on the web: are tasks sandboxed?**

Yes. In Claude Code on the web, Anthropic's feature for delegating coding tasks from a browser (now called cloud sessions), every task runs in an isolated sandbox environment. That sandbox carries two kinds of restrictions: network restrictions and filesystem restrictions. Anthropic described this design in its October 20, 2025 announcement under the label "Security-first cloud execution" and pointed readers to its engineering blog and documentation for a deeper look at Claude Code's sandboxing approach.